Claude Opus 4, whose model ID is `claude-opus-4-20250514`, was deprecated on April 14, 2026. The deprecation announcement scheduled its retirement on the Claude API for June 15, 2026. Anthropic recommended that developers using it migrate to Claude Opus 4.8. Claude Sonnet 4 was deprecated in the same announcement with the same retirement date.